Ravi reviews a teammate's pull request for a support-call analytics bot. The code logs "connected" the moment the socket opens, and he doubts that this is the right moment.

The Zoom plugin's RTMS (Real-Time Media Streams) bot example does not treat an open socket as success. Opening the signaling WebSocket only triggers the handshake. The connection counts as established when a message arrives with `type: 'handshake_response'` and `status: 'success'`. Any other status closes the socket and rejects with `Handshake failed:` followed by `msg.error`:

```javascript
if (msg.type === 'handshake_response') {
    clearTimeout(timeoutId);

    if (msg.status === 'success') {
        console.log('[SIGNALING] Handshake successful');
        resolve(ws);
    } else {
        ws.close();
        reject(new Error(`Handshake failed: ${msg.error}`));
    }
}
```

Ravi asks his teammate to move the success log into the branch that resolves, so a rejected handshake is reported as a failed attempt.